`onSmartSummaryStateEnabledButNotStarted`, a callback in the Zoom Meeting SDK for Windows, reports that Smart Summary (AI-generated meeting summaries) is enabled and ready to start. Its argument is an `IMeetingStartSmartSummaryHandler*`. If `IsForRequest()` is false, the app can begin the summary directly with `StartSmartSummary()`. A true value is treated in the Zoom plugin's example, from Anthropic's knowledge-work-plugins repository, as another user's request to start.

```cpp
void onSmartSummaryStateEnabledButNotStarted(
    IMeetingStartSmartSummaryHandler* handler) override 
{
    if (handler) {
        if (handler->IsForRequest()) {
            // Request from another user to start
        } else {
            handler->StartSmartSummary();
        }
    }
}
```